`end_turn` and `max_tokens` are two values that `stop_reason` can hold in a Claude Messages API response. A short greeting from Claude Opus 5.6 with a limit of 1024 tokens shows `end_turn`. The value `max_tokens` shows that the request's `max_tokens` limit ended the response. Token counts sit in the `usage` object:

```json
{
  "stop_reason": "end_turn",
  "usage": {
    "input_tokens": 12,
    "output_tokens": 6
  }
}
```

This excerpt reports 12 `input_tokens` and 6 `output_tokens`.